**A `401` or a `403` from the same stale credential**

Either status can appear when an app keeps sending a credential that belongs to an ended connection, even though the customer has since linked again. The Claude API may answer 403 `user_profile_billing_not_authorized`, or it may answer 401 `authentication_error`. Both go away through the same change: send the token that came with the new connection. The rule underneath, in linked billing on Claude Platform OAuth (beta), is that a customer's access token works for its issuing connection and no other.